**Last time I built something similar with Claude, we hit a couple of weird bugs and eventually fixed them. For the new version, should I bring those up or let Claude work it out again?**

Bring them up in your first prompt. Any quirk you already know about, whether from an earlier Claude session or your own debugging, is worth stating before the build starts. An anatomy explorer using the npm package `@ebi-gene-expression-group/anatomogram` shows why: its SVGs render invisible by default, and their UBERON IDs, which the app uses to target structures, get stripped during optimization. When the prompt omits those two notes, Claude produces working code that displays a blank screen and then spends iterations finding the cause.